Andy Fang, co-founder of DoorDash, said on Office Hours with Boris Cherny that each team needs its own channels and forums where people feel comfortable sharing their experience with AI tools. He meant both the wins and the shortcomings. In his view, showing a workflow that someone tried and that didn't work, or an integration that "wasted a bunch of tokens," is just as important as showcasing something that went well.